**Q: My first call with a prospect was captured in Zocks. I believe prospect intake in Claude for Financial Advisors can reuse that so nobody has to repeat themselves. Do I have that right?**

You do, provided the tool is connected. If a meeting-intelligence tool such as Zocks is connected, the prospect-intake skill has Claude check it for a prior conversation with that prospect and pull the facts it already captured, including goals, life details and account mentions. Claude is told to reuse those facts instead of asking you or the prospect for them again. It should also cite them as coming from that conversation, and it should not treat them as missing when it cleans the files in Step 2.